Dividing a team's shared monthly budget by headcount and using the result as each person's cap defeats the purpose of sharing on a Claude Enterprise plan. The group then has per-person limits again, as if no shared amount existed. With pooled group budgets, which are in beta, the per-person cap should serve only to guard against one user spending an unusually large amount. That cap is the setting called Member monthly limit.